Marco, who builds tooling for a game studio, is writing a helper that reviews asset-loading code and packaging it as a subagent in a Claude Code plugin. He wants to know which settings he may put at the top of the agent's Markdown file instead of guessing at them.

A plugin agent's frontmatter, the block between the `---` lines, supports `name`, `description`, `model`, `effort`, `maxTurns`, `autoCompactWindow`, `tools`, `disallowedTools`, `skills`, `memory`, `background`, `omitClaudeMd`, `isolation`, `color`, and the `cacheTtl` key of `experimental`. For `isolation`, `"worktree"` is the only valid value.

```markdown
---
name: asset-reviewer
description: Reviews asset-loading code. Use after edits to loaders.
model: sonnet
isolation: "worktree"
---

Read the changed loader files and report problems.
```

Four fields have no effect in a plugin agent: Claude Code ignores `permissionMode`, `hooks`, `mcpServers`, and `initialPrompt`. Marco saves the file under `agents/` in the plugin.